**Client helpers in the Anthropic Go SDK**

`param.SetJSON` is a convenience helper that the Anthropic Go SDK (`anthropic-sdk-go`) added in version 1.20.0 (2026-01-29). Earlier releases supplied other client aids. Version 1.8.0 (2025-08-08) made JSON HTML escaping optional. Version 1.5.0 (2025-07-03) added `RequestID` to API errors, a debug log helper, and an escape hatch for null slices and maps.